# Questions About Documents in the `legal-clinic` Plugin

Anthropic's `legal-clinic` plugin, in the GitHub repository anthropics/claude-for-legal, is built for law school clinics. Its setup skill, `cold-start-interview`, addresses both how documents reach the plugin and what rules govern them.

**Which outside systems can the plugin use?**
It can work with the case management system Clio and with three document storage services: Google Drive, SharePoint and Box.

**Does a clinic need any of them?**
No. Local file access alone supports the core features, which are intake, draft, client letter, research-start, deadlines, semester handoff and supervisor review. A feature whose connector is missing falls back to a manual alternative instead of failing silently.

**What changes when Box is connected?**
Document pulls become automatic. The plugin also works without Box, in which case users paste documents.

**How is Box connected?**
The skill's example gives two routes. Claude Cowork users follow Settings → Connectors → Add → Box → sign in. Claude Code users add the Box MCP to their config or go through `/mcp`.

**Who decides what may be pasted into a session?**
The clinic sets that rule. One of the skill's ethical preconditions concerns privileged and confidential material, and it has the clinic document the data-handling rules that students are expected to follow.

**What do those rules cover?**
They cover five points: what gets pasted into sessions, where outputs are stored, who has access, how long material is retained locally, and how student turnover affects access. Students in a clinic turn over every semester.